**Port 8080, a 30-second shutdown timeout, and strict keys**

On Docker Compose, the reference proxy for a Claude Enterprise MCP tunnel listens on port 8080 (`listen_addr: ":8080"`), logs at the info level (`log_level: info`), and has a 30-second shutdown timeout (`shutdown_timeout: 30s`). It reads its server certificate from `/data/tls.crt` (`tls.cert_file`) and its key from `/data/tls.key` (`tls.key_file`). Server addresses go under `routes`, and permitted IP ranges under `upstream.allowed_ips`. A key that the proxy doesn't recognize is refused, a behavior that comes from `local_tunnel_client: true`. The file that holds all of this is `config/mcp-proxy.yaml`.